# How the Model Context Protocol Connects Claude to External Services

The Model Context Protocol (MCP) is a protocol that connects Claude to external services and data sources without requiring the developer to write tool schemas by hand. A tool schema is the JSON description of a tool.

**Where the work lives.** An application that integrates Claude with an outside service needs tools to be defined and then executed somewhere. MCP's architecture moves both burdens, definition and execution, off the developer's own server and onto specialized MCP servers. The developer's application reaches those servers through an MCP client.

**How the two sides talk.** MCP clients and MCP servers communicate by exchanging the protocol's message types. The communication system is transport-agnostic, meaning that the protocol is not tied to one particular way of carrying messages between client and server.

**The path of a request.** The complete MCP request-response flow has three stages:

1. A user submits a query.
2. The request passes through an MCP client to an external service.
3. The result travels back to Claude.

Consider an application in which a user asks a question about a stored document. Without MCP, the team behind the application would write a schema for a document-reading tool and run that tool on its own server. With MCP, a specialized MCP server defines and executes the tool, the application's MCP client exchanges messages with that server, and the document's content returns to Claude.